Keeping invented numbers away from operators takes two mechanisms in the commerce-agents merchant agent (GitHub repository anthropics/commerce-agents). For prose, the prompt requires that a figure come from a tool result in the current conversation, and eval cases grade that rule. For cards, code ensures that no figure is model-authored: `resolve_metrics` in `merchant_agent/enrichment.py` matches each pick to the snapshot, a queried series, a campaign or a recorded analysis, and discards the remainder with a note. The component that works this way is `present_metrics`.